If Claude Code keeps starting processes outside your organization's required launcher after you set `CLAUDE_CODE_PROCESS_WRAPPER`, check whether the background service and sessions were already running. Both read the variable a single time, when they start, and go on spawning unwrapped processes until they are restarted. The fix has two parts. First, shut down the on-demand service so that a later command like `claude agents` brings up a wrapped replacement. Second, restart every `claude` session that is still open. The shutdown command is `claude daemon stop --any`. The variable needs Claude Code v2.1.208 or later and has no effect on Windows.